Large data volumes and personally identifiable information (PII) make it difficult to copy a company's real records for use in agent evals. A narrower start helps: copy just the tables the process reads from and writes to, then settle with the data owners both the copying frequency and who is allowed to view the copies. This advice comes from Anthropic, in the December 14, 2026 article "Don't let infrastructure slow down your agent build."